**A complete `INVALID_JSON` error result on the Claude API**

The `INVALID_JSON` error result is the `tool_result` block that an application returns when input from fine-grained tool streaming cannot be parsed:

```json
{
  "type": "tool_result",
  "tool_use_id": "toolu_01A09q90qw90lq917835lq9",
  "is_error": true,
  "content": "{\"INVALID_JSON\": \"<the unparseable input you received>\"}"
}
```

Its `content` value is a string, which explains the escaped inner quotes: the wrapper object has been serialized before being placed there. `is_error` is `true` because the tool did not run. This block is not sent for a strict tool call whose block stays open, since that call is left out of the next request.